Zoom's web SDK, from v2 onward, has two video modes, according to the HD video resolution guide in the Zoom plugin for Claude, a partner-built plugin in the anthropics/knowledge-work-plugins repository. WebRTC is the primary mode, and the guide credits it with enhanced performance, adaptive bitrate and better congestion control. WebAssembly is the fallback mode, described as using a custom Zoom codec, delivering more reliable 720p and supporting virtual backgrounds.